An engineer at a travel booking startup copies a private key onto each new host with a shell script, although the team already keeps its secrets in a secret manager. The key signs agent tokens for their self-hosted Claude Managed Agents server, and the server can take it from either place.

`agent_identity.key_file` (`CMA_AGENT_IDENTITY__KEY_FILE`) is the path of a PEM private key file. `agent_identity.key_secret` (`CMA_AGENT_IDENTITY__KEY_SECRET`) is the name of a secret in your secret manager that holds the PEM private key, which removes the need for the script. Write that name without `secret_store.prefix`, the setting for the start of the names of secrets that the server creates.

```yaml
secret_store:
  type: aws_secrets_manager
  prefix: cma/
  region: us-east-1
agent_identity:
  issuer: https://agents.example.com
  key_secret: signing-key
```

The server needs exactly one key location, so remove `key_file` when you add `key_secret`.